**When the TypeScript AWS package gained message threads**

Message threads became a supported API feature in Anthropic's TypeScript package for AWS on 2026-10-22. A developer who wants them and has version 1.0.0 installed is one release short. Support for message threads was added in version 1.1.0 of the AWS SDK package, which is kept in the `anthropic-sdk-typescript` repository under `packages/aws-sdk`.